Forgetting a permission at creation time can't be fixed by adding it to the same key later. Imagine a job for a Claude Enterprise organization whose key was made with Compliance API scopes, and which then also needs `read:analytics`. That scope can't be attached to the existing credential. For this reason, list all the scopes a program requires and select them together when you create its Enterprise Admin API key in claude.ai.